**SAML is configured for our Claude app in PingOne. How do I switch on user provisioning from PingOne too? We're an Enterprise customer.**

You can use SCIM provisioning, which Claude offers on Enterprise plans and eligible Console organizations only. In PingOne, open the Claude application's settings and go to the Provisioning tab. Enable Outbound Provisioning, then enter the SCIM endpoint URL and the access token. Both values come from the WorkOS setup flow in Claude's Identity and access settings, which Enterprise plans reach at claude.ai/admin-settings/identity. Finish by mapping `emails[primary].value` to the PingOne Email Address attribute, the same one your SAML configuration uses. Team plans skip this step and can use JIT provisioning instead.